One million tokens, written as 1M, is the size of the context window (the span of text that a model can work with at once) in a pair of models that Anthropic announced together. The pair also shares a second property, which is that adaptive thinking is always on. These models are Claude Fable 5, open to all customers, and Claude Mythos 5, which goes to Project Glasswing participants.